**Symptom: tunnel requests keep failing although the leaked connect token is revoked and replaced**

*Product:* MCP tunnels in Claude Enterprise, deployed with Helm, with the connect token in a Secret that you store yourself.

**What you see.** An Owner revoked a leaked connect token, the credential that a cluster or host uses to connect to the tunnel. The engineer deployed a new one. Some requests to the MCP servers behind the tunnel still fail.

**Check your own side first.** Every cluster or host that used the revoked token stays disconnected until it has a new one. On Helm, a Ready pod is connected. This command prints the connect token Secret that each pod reads, for an install named `mcp-tunnel`:

```bash
kubectl -n mcp-tunnel get pods -l app.kubernetes.io/instance=mcp-tunnel,app.kubernetes.io/component=gateway \
  -o jsonpath='{..env[?(@.name=="TUNNEL_TOKEN")].valueFrom.secretKeyRef.name}'
```

The output should hold the new Secret's name and no other.

**Then check the clock.** A revoke does two things, and their timing differs. The revoked token cannot open any new connection. Connections that were already open with it end within about 5 minutes, and during an outage of Anthropic's token check they end within 1 hour. Someone who copied the token and connected before the revoke can go on taking your requests until those connections close, and the requests taken that way can fail.

**What the holder gets.** With nothing but the connect token, the holder can take requests but cannot read them. That limit describes the token alone. If stored keys, a host, an Owner's account, or both a setup token and a connect token could be exposed, check whether the procedure for a compromised MCP tunnel applies.

**What to do.** Continue the leak response without waiting for the old connections to end.